**Support reply: `capabilities.compaction` and Claude Mythos 5.1 on Amazon Bedrock**

> We read `capabilities.compaction` from the Models API with the beta header and planned to gate our summarizer on it. Can we use it to decide whether thinking survives compaction for Claude Mythos 5.1 on Bedrock?

That field answers a different question. It reports on-demand compaction itself, and it does not report whether thinking stays valid in the turns you keep.

Under preserved thinking, a replayed `thinking` block is valid only while the conversation before it is unedited. On-demand compaction (beta `compact-2026-09-04`) offers an append-only form in which thinking in the kept turns remains valid. A compaction request carries this field:

```json
"compaction": {"type": "summarize"}
```

The form exists on five platforms: the Claude API, Claude Platform on AWS, Google Cloud Vertex AI, Microsoft Foundry and Claude in Amazon Bedrock (`bedrock-mantle`). Bedrock's presence on that list does not cover every model, since the supported models differ by platform. On Amazon Bedrock, Claude Mythos 5.1 is not listed for the form, and neither are Claude Mythos 5.2 and Claude Fable 5.2. Treat it as unavailable for your pairing, and apply the same rule to any model missing from a platform's list.

For gating, use the Availability section of `https://platform.claude.com/docs/en/build-with-claude/compaction-thinking-blocks`, which names the form's models and platforms.

Where the beta is unavailable, the history shapes it covers have no append-only form, and the same is true of shapes covered by `inline-tools-2026-09-15` where that beta is missing. In your case, measure what summarizing does to the thinking you replay and decide whether it is acceptable, and freeze and replay the content you have already sent.